A subtitle-editing tool shows customers a cost preview based on one fixed tokens-per-word ratio, measured long ago on English scripts with Claude Sonnet 4.6. Previews now miss for other languages and for jobs sent to Claude Opus 4.8.

A single ratio cannot work. Tokens are the pieces of text that models process, and how many a text produces depends on the model's tokenizer, the language and the type of content. Claude 4.7 and later models, including Claude Opus 4.8, and Claude Mythos Preview (`claude-mythos-preview`) use a newer tokenizer. It produces approximately 30 percent more tokens for the same text than earlier models such as Claude Sonnet 4.6.

That percentage is approximate, so it is a poor replacement constant. To see how many tokens a request uses on a specific model, count it with the Claude API's Token counting feature, using the ID of the model that will run the job.